Claude Managed Agents vaults hold the email and Salesforce credentials for the Nakama, the fleet of agents that Shahboz Ibragimov, a business development representative on Anthropic's Japan team, described in a post dated October 16, 2026. His agents work inside his inbox and the company's Salesforce records. He wrote that he wanted this access under control because what it reaches is customer conversations and company records.